**Q: Our repository has a subfolder with its own `.claude/settings.local.json`. It grants an outside folder and sets `autoMemoryDirectory`, but Claude Code seems to ignore both. Why?**

Claude Code 2.1.359 (January 5, 2027) restricted what a subfolder's own `.claude/settings.local.json` can do, in two separate ways.

First, that file stopped granting outside folders while `blockReadsOutsideWorkingDirectories` or `blockWritesOutsideWorkingDirectories` is on. If either setting is on, add the folder with `/add-dir`.

Second, `autoMemoryDirectory` in a subfolder's own file became ignored. This restriction was not tied to the two blocking settings. Move `autoMemoryDirectory` to the file at the repository root, which is where Claude Code expects it from 2.1.359 on.